The MCP integrations table in the README of anthropics/financial-services (Claude for Financial Services) names the providers behind the repository's data connectors, which are MCP servers that link Claude to outside data. The providers are Daloopa, Morningstar, S&P Global, FactSet, Moody's, MT Newswires, Aiera, LSEG, PitchBook, Chronograph, Egnyte and Box. Access through MCP may require a subscription or API key from the provider concerned.